**We have an Enterprise Admin API key with the two project tag scopes. Now I want to pull project IDs from the Analytics API. Can the primary owner just tick another box on that key?**

No, a scope can't be added to an existing Admin API key. Getting project IDs from the Analytics API requires `read:analytics`, and the key has to include it at creation. Your primary owner would need to create a key in claude.ai that has it from the start.

For a Claude Enterprise project tagging job (project tags are in beta), ask for `read:analytics` along with `read:project_tags` for `GET` requests and `write:project_tags` for `POST` requests. The `read:analytics` scope is needed for tagging when the Analytics API is your source of project IDs.